**Q: After every event my boss wants a summary, and I dread pulling it together. Would the RSVPify connector let Claude do that part?**

Generating a custom report or an event wrap-up is one of the things the RSVPify connector for Claude is listed as doing. RSVPify is an event operations platform, and the connector lets Claude produce its reports inside the conversation. RSVPify's Claude marketplace listing shows this example prompt:

"Give me a wrap-up for the Leadership Summit – attendance, top registration questions, dietary requirements, and revenue"

Four topics are requested there for a single named event: attendance, the top registration questions, dietary requirements and revenue.